The name and ID of a finished seating chart are in hand, but a conference-venue app has to email the chart itself. Its Go developer listed the Claude agent's files under `client.Beta.Files` and now needs the actual bytes.

For a Claude Managed Agents session (one run of the agent), listing and downloading use different namespaces of the Anthropic Go SDK. The session-scoped listing is on `client.Beta.Files`, while the download is on `client.Files`. With `f` as a listed file, the response body is read fully and then closed:

```go
resp, err := client.Files.Download(ctx, f.ID, anthropic.FileDownloadParams{})
if err != nil {
    panic(err)
}
data, err := io.ReadAll(resp.Body)
resp.Body.Close()
if err != nil {
    panic(err)
}
```

`data` now holds the chart for the email attachment. This works only when `f.Downloadable` is true, since other files return a 400.